**First week with the Claude API. My Python code reads the resume token straight out of `stop_details`, and sometimes it crashes because the token isn't there. Did I break something?**

Probably not. With Resumable Messages enabled (beta, header `resumption-2026-10-08`, on models like `claude-sonnet-5-6`), every response has `stop_details`, but only some stops carry a token. A `max_tokens`, `server_timeout` or `pause_turn` stop can come with another resumption type, such as `unavailable`. New types can be added, so test for `available` itself. In Python, on the parsed JSON body:

```python
resumption = body["stop_details"].get("resumption") or {}
if resumption.get("type") == "available":
    token = resumption["token"]
else:
    stop_reason = body["stop_reason"]
```

Without a token, branch on `stop_reason`. A value like `end_turn` means the turn is over. A turn that was cut short with no token can still be continued through the feature's troubleshooting procedure.